**Just got my Admin API key. What should my very first Claude Code analytics request look like, headers included?**

Store the key in `ANTHROPIC_ADMIN_KEY` and run this cURL command against the Claude Code Analytics API:

```bash
curl "https://api.anthropic.com/v1/organizations/usage_report/claude_code?starting_at=2025-09-08&limit=20" \
  -H "anthropic-version: 2026-10-21" \
  -H "x-api-key: $ANTHROPIC_ADMIN_KEY"
```

Two headers are sent: `anthropic-version` with the value `2026-10-21`, and `x-api-key` with your Admin API key. In the query string, `starting_at=2025-09-08` selects the one UTC day to report on, and `limit=20` sets how many records come back per page. Replace the date with the day you want. A key scoped to a single workspace won't work in place of the Admin API key.